**I swapped the tool list on a Claude Managed Agents session yesterday, yet today's new sessions have the old tools. Didn't my edit save?**

It applied to that one session only. Changing `agent.tools` or `agent.mcp_servers` through UpdateSession (`POST /v1/sessions/{session_id}`) is a session-local override and leaves the saved agent configuration alone. That call also has a precondition: the session must be `idle` for those two fields to be changed.

To alter the saved configuration itself, use UpdateAgent (`POST /v1/agents/{agent_id}`). In Python and TypeScript these are two different methods, `client.beta.sessions.update` for the override and `client.beta.agents.update` for the agent. Both routes are part of the Managed Agents beta and use the `anthropic-beta: managed-agents-2026-04-01` header.